**I re-ran the setup container expecting a fresh tunnel token, and it wouldn't rotate. Is there a flag I should tack onto the command?**

The setting you need is `--token-version`, and it belongs in the compose file. In a Docker Compose deployment of Claude Platform MCP tunnels (research preview) with programmatic access, the setup binary declines to rotate the tunnel token if that integer is the same as before. Open `docker-compose.yaml`, find the `setup` service's command, and raise the number, for example from `--token-version=1` to `--token-version=2`. Editing the file, rather than supplying the argument on the command line, keeps the new value in place for later runs of the setup component. With your Workload Identity Federation variables exported, run:

```bash
docker compose run --rm setup
```